Three retrieval tools named after presentations (`get_presentation`, `get_presentation_links` and `get_presentation_theme`) sit alongside three named after slides (`get_slide`, `get_slide_examples` and `get_team_slide_template`). With `get_context`, that makes seven `get_` tools in total. They come from the tool list of Beautiful.ai MCP, a presentation connector on the Claude marketplace.